# Startup checks in self-hosted Claude Managed Agents sandboxes

On Kubernetes, a self-hosted Claude Managed Agents sandbox tests its own isolation before it starts. It attempts connections to addresses that should be out of reach, and one success keeps it from starting. The `worker` container then logs `refusing to start: this pod can still reach` and the address.

The targets depend on `egress.mode`, the value in `cma-values.yaml` that sets what sandboxes may reach. All modes test the cluster's API Service and cloud metadata services. The `closed` and `gateway` modes add these:

| Target | Addresses | TCP ports | Modes |
| --- | --- | --- | --- |
| Internet | `1.1.1.1`, `2606:4700:4700::1111` | 53, 80, 443 | `closed`, `gateway` |
| Cluster DNS | Servers in the pod's `/etc/resolv.conf` | 53 | `closed` only |
| NodeLocal DNSCache | `169.254.20.10` | 53 | `closed`, `gateway` |
| Google Cloud's DNS | `169.254.169.254` | 53 | `closed`, `gateway` |
| Amazon VPC's DNS | `169.254.169.253`, `fd00:ec2::253` | 53 | `closed`, `gateway` |
| LocalDNS on Azure Kubernetes Service (AKS) | `169.254.10.10`, `169.254.10.11` | 53 | `closed`, `gateway` |
| Azure's DNS | `168.63.129.16` | 53 | `closed`, `gateway` |

Internet is the only row with web ports; the DNS rows use port 53 alone. Cluster DNS is the one row that `gateway` mode skips.

A sandbox that starts hasn't proved that DNS is sealed. A network policy that opens cluster DNS to all pods lets sandboxes send data out in lookups, and the startup checks can miss that access. For that reason, the DNS checks in the release archive's documentation should be run when you install and whenever network policies change.